**Case study: three customers putting Anthropic commitments to use in the Claude Marketplace**

One feature of the Claude Marketplace lets customers spend a portion of their committed Anthropic spend, also called an Anthropic commitment, on software from other companies. In the agents and products category, that software is Claude-powered, and Anthropic's examples of the companies selling it include CrowdStrike, Cursor, Harvey, Legora, Lovable and Snowflake.

Anthropic's launch announcement of September 23, 2026 included a customer spotlight naming three companies that had directed part of a commitment to another vendor through the marketplace.

| Customer | Where part of the commitment went | The vendor's role for that customer |
|---|---|---|
| CodeRabbit | Vercel | Where CodeRabbit's coding agents run |
| Power Digital | Snowflake | Where its data lives |
| ThoughtSpot | Snowflake | Where its data lives |

According to Anthropic, CodeRabbit put part of its commitment toward Vercel, the place its coding agents run. Power Digital and ThoughtSpot, Anthropic reports, did the same thing with a different vendor, Snowflake, which is where those two companies keep their data.

Two details hold across all three accounts. Each customer applied part of its Anthropic commitment, consistent with the marketplace's description of "a portion" of committed spend. Each also chose a vendor that hosts something of its own, coding agents in one case and data in the other two. Snowflake appears twice in the announcement: once among the example sellers of agents and products, and again as the vendor chosen by Power Digital and ThoughtSpot.